**Q: Our company turned on both the built-in browser and the Chrome extension for Cowork. How does Claude decide which one to use for me?**

You decide. When a Team or Enterprise organization enables both the browser built into the Claude Desktop app and Claude in Chrome (the extension for your own Chrome browser), each user picks one with the **Preferred browser** toggle in Settings > Cowork, and Claude uses that choice for web tasks. Your starting preference depends on what you already have. People who already use Claude in Chrome keep it as their preferred browser, while people without the extension get the built-in browser.